Every few months, someone at a veterinary clinic software vendor pastes a Claude API key into the configuration of a visit-notes formatter. The service runs on a kubeadm cluster the company manages itself, and the engineer on call wants the pod to prove who it is using something the cluster already produces.

Workload Identity Federation (WIF) on Claude Platform fits this. Self-managed Kubernetes clusters, including kubeadm, k3s, OpenShift and on-premise distributions, sign an OIDC JSON Web Token (JWT) for every pod through projected service account tokens. The cluster's API server acts as the OIDC issuer, the party that signs those tokens.

The pod presents its projected token and exchanges it for an Anthropic access token. To allow that, the engineer projects the token into the pod, then registers the cluster as a federation issuer and creates a service account and a federation rule in the Claude Console.